**How do I debug a user profile that won't show ZDR as active?**

*Question:* On the Claude API, my end customer's data retention exemption status isn't `active`, with no explanation. Where do I start?

*Answer:* The response carries no reason, so work through the zero data retention (ZDR) checks in this order:

1. Ask the end customer if their application to Anthropic is in review, declined, or still approved.
2. Ask if they linked the user profile to the organization Anthropic approved.
3. Confirm your side: every prerequisite is met (such as a Legacy ZDR arrangement and your company's Enterprise Frontier Safeguards approval), the Platform Zero Data Retention terms are accepted, and `access_type` is `application`.
4. If they're approved and the status still isn't `active`, ask your account team to have Anthropic check the user profile.

Meanwhile, use the workspace with 30-day retention.